**Checking who has accepted, and taking someone off the list**

A wedding planner keeps a paper list of the vendors she emailed about a seating chart made in Claude. She has lost track of who responded, and one florist is no longer on the job.

The artifact's Share menu already holds this list. With email invitations for Claude artifacts (beta on Pro, Max, Ultra, Team, and Enterprise plans), invited people appear under Guests on Team and Enterprise plans. On Pro, Max, and Ultra plans, they're usually listed right after you. Invitations nobody has accepted yet sit under Pending invites, and pointing at one, or moving to it with the keyboard, shows when it expires.

From the same menu she can change a vendor's access level or remove the florist, whose access ends right away. She needs Claude on the web or Claude Desktop, because the iOS and Android apps can't change sharing settings.